**`tool_result` as the home for generated and fetched images**

A `tool_result` can carry the image that its tool generated or fetched, and placing it there is the second-ranked image strategy under preserved thinking, after downscaling at ingestion. The benefit is removability. Server-side context editing in the Claude API clears old tool results with no client edit, so thinking blocks on models such as Claude Fable 5.2 and Sonnet 5.5 stay valid. An image in a plain user turn has no server-side pruning path.